**Worked example: a budget spreadsheet across two surfaces**

When Anthropic announced on August 12, 2026 that the Claude in Chrome side panel had become a Claude Cowork session, it illustrated the change with a budgeting task. Claude Cowork is the session used for longer, multi-step work on desktop, web, and mobile.

**The task.** A user is putting together a budget spreadsheet and needs invoices from several vendor portals.

**The tool.** Claude in Chrome is a browser extension. It lets Claude see the page that the user is on and act in it by clicking links, typing text, navigating between pages, and filling out forms. It does this with the user's existing logins.

**Stage one, in the browser.** The user asks Claude in Chrome to collect the invoice amounts and dates. Claude opens the tabs for the portals, reads each invoice, and builds the spreadsheet.

**Stage two, in the desktop app.** The user picks up the same session in the Claude desktop app. There the user can add files from the computer, or import last month's budget and ask what has changed.

**Why the handoff works.** Claude Cowork sessions live with the user's account rather than on one device. The session that gathered the invoices in the side panel is therefore the one that continues on the desktop, and the context is maintained as the work moves between surfaces.